`datasets` and `pandas` are the two data libraries installed by the Claude Cookbook tutorial "How to build a RAG system using Claude and MongoDB" (March 6, 2024). The `datasets` library belongs to the Hugging Face ecosystem and gives access to pre-processed, ready-to-use datasets, which serve for training and fine-tuning machine learning models or for benchmarking their performance. The `pandas` library supplies data structures and methods for data manipulation, processing and analysis in Python.